Keeping all key services in the same AWS cloud instance is what Anthropic's case study credits for making an education company's rapid growth possible. Its CEO, David James Clarke IV, said that serving Claude from inside the company's AWS infrastructure through Amazon Bedrock had lowered costs, strengthened security, improved the performance of its middleware and let the business scale faster. The company is Praxis AI, which builds Claude-powered digital twins of professors.